Dana runs fact-finding for a trade newsletter, using an agent on Haiku 4.5 that searches and fetches web pages. It misses too many hard questions, and she wants to know how far occasional help from a stronger model could lift it.

Anthropic measured this when it announced the advisor tool on April 9, 2026. With that tool, the executor model that runs the task can consult an advisor model for guidance. In Anthropic's BrowseComp evaluation, Haiku 4.5 scored 19.7% alone. With Opus 4.6 as its advisor it scored 41.2%, more than double.

The evaluation covered 1,266 problems with one attempt each. Thinking was turned off, and the models had web search and web fetch tools, without programmatic tool calling or context compaction. The Haiku 4.5 advisor run did not use Anthropic's suggested system prompt for coding.